Before any HTML is built, a Claude Code usage report needs its numbers as JSON. Anthropic's session-report skill obtains them in its first step with this command, which writes the last 7 days of usage to `/tmp/session-report.json`:

```sh
node <skill-dir>/analyze-sessions.mjs --json --since 7d > /tmp/session-report.json
```

Claude replaces `<skill-dir>` with the absolute path of the folder holding the skill's SKILL.md, because that folder also contains the bundled Node script being called, `analyze-sessions.mjs`.